Cache activity, input volume, output volume and estimated spending can all be traced to a specific Claude model in Claude Code Analytics API data. For each model used, a record lists an identifier such as `claude-opus-5` in `model`, the four counts `tokens.input`, `tokens.output`, `tokens.cache_read` and `tokens.cache_creation`, and an `estimated_cost` whose amount is in US cents. These per-model entries are collected in the array named `model_breakdown`, so a record's overall token use comes from adding across that array.